**Our job hits the Claude API about every twenty minutes with the same big system prompt. Is the cache stuck at five minutes, or can I make it last longer?**

It can last an hour. Five minutes is only the default time-to-live (TTL) in Claude API prompt caching. To get a 1-hour TTL, add the `ttl` field with the string `"1h"` and keep `type` as `"ephemeral"`. Using the TypeScript SDK with a marked system block:

```typescript
const response = await client.messages.create({
  model: "claude-opus-5-6",
  max_tokens: 16000,
  system: [
    {
      type: "text",
      text: "You are an expert on this large document...",
      cache_control: { type: "ephemeral", ttl: "1h" }, // 1 hour TTL
    },
  ],
  messages: [{ role: "user", content: "Summarize the key points" }],
});
```

Omitting `ttl` leaves you with the 5-minute default.